**Q: Setup script for my Claude Code cloud environment runs about ten minutes. Will it be cached?**

Not at that length. Claude Code caches a setup script only when it finishes in roughly five minutes, so a ten-minute script misses the condition. The setup script is part of the cloud environment, the saved configuration that every cloud session runs in and that also controls network access and environment variables. If you want caching, cut the script down until it completes within about five minutes. Don't confuse this threshold with the other time limits in cloud sessions: the commands Claude runs and SessionStart hooks have their own default timeouts, and you can change those.